# Worked example: localhost impersonation of an MCP client

This example traces an attack described in SEP-991, the Model Context Protocol (MCP) proposal created 2025-07-07 (Final, retained as a historical record) that introduced Client ID Metadata Documents. Such a document is JSON hosted at the URL a client uses as its OAuth `client_id`. The legitimate client publishes the proposal's sample:

```json
{
  "client_id": "https://app.example.com/oauth/client-metadata.json",
  "client_name": "Example MCP Client",
  "client_uri": "https://app.example.com",
  "logo_uri": "https://app.example.com/logo.png",
  "redirect_uris": [
    "http://127.0.0.1:3000/callback",
    "http://localhost:3000/callback"
  ],
  "grant_types": ["authorization_code"],
  "response_types": ["code"],
  "token_endpoint_auth_method": "none"
}
```

**Attempt one: a substituted redirect.** The attacker presents this `client_id` with a redirect URI of their own. The attempt fails, since HTTPS binds the listed URIs to the client's identity and the attacker's URI is not among them. This is the manipulation attack that the documents prevent.

**Attempt two: the same port.** The attacker proceeds in three steps:

1. Supplies `https://app.example.com/oauth/client-metadata.json` as the `client_id`.
2. Binds to localhost port 3000, the one the real client uses.
3. Intercepts the authorization code once the user approves.

Nothing looks wrong to either observer. The server fetched the correct document, and the user read the correct name, "Example MCP Client". That is why detection is difficult and why the document by itself cannot stop this attack.

**What the proposal asks for.** Servers SHOULD display additional warnings for localhost-only clients, and this client's two redirect URIs are both local. A complete fix is out of scope for SEP-991. Switching to Dynamic Client Registration (DCR), where clients send metadata to a register endpoint, does not remove the problem, because the risks with localhost redirects are the same under both methods.